**Giving each agent session its own isolated pod**

Priya runs the platform team at a logistics company. Her developers build agents on Claude Managed Agents (CMA), and she wants the agents' work to happen on the Kubernetes cluster that her team already operates. Her first sketch was a home-made script that would start a container whenever a session began.

She can drop the script, because the self-hosted sandboxes of Claude Managed Agents run on a Kubernetes cluster. Each session gets one pod, and that pod runs under gVisor, a sandboxed runtime. The pods are managed by the Agent Sandbox controller, the project at `kubernetes-sigs/agent-sandbox` on GitHub.

Priya's cluster needs nodes that can run gVisor, the Agent Sandbox controller, and a CNI (the cluster's network plugin) that enforces NetworkPolicy. With those in place, she installs the Helm chart `cma-sandboxes`.